**What kinds of connection can a managed MCP server use in Claude Desktop on 3P? I want to run one as a program on the laptop, and I also saw something called policy-only.**

The `transport` field of a `managedMcpServers` entry tells the app how to connect: HTTP, legacy SSE or a local command. A program on the user's machine is the local command case, which the in-app configuration window labels **Local command (stdio)**. For that kind of entry `transport` is required and must be `stdio`:

```json
"transport": "stdio"
```

Policy-only is different from the other three because it connects to nothing. Its purpose is to set the tool policy for a plugin's server.